**Q: I usually save the "why this matters" pitch for my closing slides so the data speaks first. Is that what the bio-research plugin suggests?**

No. The Optimization Function Selection skill in Anthropic's bio-research plugin advises stating your evaluation framework, meaning the standard by which the work should be judged, within the first 2 slides of a talk. It offers one opening frame per project type:

- Basic science: "The goal of this work is to understand [fundamental process X] in [general system Y]"
- Technology: "We're developing a technology that will enable [critical experiment X] for [community Y]"
- Application: "This invention addresses [problem X] affecting [N] people"

You fill in the bracketed parts with the details of your own project.